**Q: Claude Code Remote Control and cloud sessions both open at claude.ai/code, so aren't they two names for the same thing?**

No. They share the claude.ai/code interface, but the session runs in a different place. Remote Control executes on your own machine, and the browser is a window into that local session. Your local MCP servers, tools, and project configuration stay available, and your computer has to stay on with the `claude` process running. A cloud session executes on cloud infrastructure, which is Anthropic-managed by default. If your task depends on an MCP server or tool set up on your laptop, Remote Control is the one that keeps it available while you work from another device.